**Q: Setting aside forms, notes, lists, workflows and fields, what other people tools does Planning Center expose to Claude?**

Six more `people_` tools appear in the Planning Center listing in the Claude marketplace:

- `people_search`
- `people_households`
- `people_background_checks`
- `people_church_campuses`
- `people_current_organization`
- `people_tabs`

Added to the four form tools, three note tools and two each for lists, workflows and fields, these six bring the people family to nineteen. With the five `groups_` tools, the listing's total is 24. Each user connects Planning Center to Claude with their own account, so Claude sees only what that user's Planning Center permissions allow.